**New to this. What do I need in order to hook Motherboard up to Claude?**

Two things are needed: your company's Motherboard workspace name and a Motherboard account. The workspace name is the first part of the web address you use to reach Motherboard, so you can find it there. When you set up the Motherboard connector for Claude, you enter that workspace name and then sign in with your Motherboard account. The account has to be one that your company has provided, because the connector requires it. After you sign in, Claude has read-only access to the workspace, limited to what your account and role allow you to see.